`generate_embedding` is the Python helper that the Claude Academy course "Building with the Claude API" uses to turn text into embeddings, meaning numbers that represent the text. It accepts either a single string or a list of strings, which makes batch processing more efficient. In step 2 of the course's retrieval-augmented generation (RAG) implementation, it receives the whole list of document chunks in one call:

```python
embeddings = generate_embedding(chunks)
```